**The user preferences endpoint in the Compliance API**

`GET /v1/compliance/organizations/{org_uuid}/user_preferences` is a Claude Compliance API endpoint that returns the instructions current members of one organization have saved for Claude. Two settings are covered. The `conversation_preferences` field holds the text of **Instructions for Claude** in claude.ai, and the `cowork_global_instructions` field holds the text of **Global instructions** in Cowork. The endpoint is in beta, and only Claude Enterprise organizations can use it.